A business intelligence developer at a grocery chain has just received a key from the primary owner of the company's Claude Enterprise organization. He is configuring a generic HTTP connector to pull staff activity figures, and the form asks for a base address and request headers.

The figures come from the Claude Enterprise Analytics API, which reports organization-wide engagement, adoption, and cost data. Its endpoints live under this base path:

```
https://api.anthropic.com/v1/organizations/analytics/
```

A cURL request to these endpoints carries two headers, which he mirrors in the connector. The `x-api-key` header holds the Analytics API key, and the `anthropic-version` header names the API version. The specific endpoints, parameters, and response schemas are in the Claude Enterprise Analytics API reference.

The key has to be the Analytics API key from claude.ai, with the `read:analytics` scope. A Console Admin API key cannot call this API.